A help desk analyst is asked to clear one finished conversation off a colleague's laptop, including the spreadsheets attached to it and the charts Claude made. He needs to know which files belong to it.

Claude Desktop on third-party (3P) stores Chat conversations the same way as tasks. Each conversation has two parts on the device:

- A session state file under `local-agent-mode-sessions/`, which records the conversation.
- A working directory, which holds the transcript, the session audit log, `uploads/` and `outputs/`.

The `uploads/` folder contains copies or hard links of the attached files. The `outputs/` folder is Claude's scratch space and contains the files Claude created during the conversation. Deleting the session state file and the working directory removes all of this, so he should first save any chart that the colleague still wants.